# Android and iOS compared: native setup for `@zoom/meetingsdk-react-native`

`@zoom/meetingsdk-react-native` is the React Native wrapper for the Zoom Meeting SDK. The setup guide for it in the partner-built Zoom plugin (GitHub repository anthropics/knowledge-work-plugins, Meeting SDK skill) gives some instructions that apply to both mobile platforms and some that apply to only one.

**What the platforms share.** According to the guide, the wrapper does not bundle the native iOS/Android Meeting SDK artifacts for all workflows. It tells developers to keep the wrapper version and the native Meeting SDK version aligned. A further note concerns older releases: for wrapper versions before `6.4.5`, the docs say that placing the native SDK manually may be required. The wording is "may be required", so manual placement is a possibility for those versions and is not stated as a certainty.

**Where they differ.**

| | Android | iOS |
|---|---|---|
| Dependency setup | Include the Zoom Meeting SDK dependency in gradle | Align the Podfile with package expectations |
| Other prerequisite | Include the required permissions | Align the framework setup with package expectations |
| Baseline from the docs | `minSdkVersion = 26`, `targetSdkVersion = 35` | None listed in this guide |
| Follow-up page | Android Setup | iOS Setup |

The Android instructions name items to add, namely a gradle dependency and permissions, and they come with two numeric values, 26 as the minimum SDK version and 35 as the target. The iOS instruction is phrased as a check that existing Podfile and framework configuration matches what the package expects.